A restaurant group's purchasing assistant, Yusuf, maintains a list of suppliers. This week he has to look up one entry, add a new bakery and drop a fishmonger that closed. The list is stored as a data set in Process Street, and he asks whether Claude has tools for it.

The Process Street integration listed on the Claude marketplace includes five data set tools: `listDataSets`, `listDataSetRecords`, `getDataSetRecord`, `createDataSetRecord` and `deleteDataSetRecord`. Judging by their names, the first lists data sets and the other four work on records. For Yusuf, `getDataSetRecord` corresponds to the lookup, `createDataSetRecord` to the bakery and `deleteDataSetRecord` to the fishmonger. Data sets are also among the things the listing says users can ask questions about and act on safely.